**Asking the observability agent a follow-up question**

After a first CI status check, you may want to dig deeper, for example into flaky tests among the recent failures. The Claude Cookbook's observability agent (notebook of September 12, 2025, built in Python on the Claude Agent SDK) supports such multi-turn exchanges through its `send_query` function. Make the first call normally, then pass `continue_conversation=True` on the next one:

```python
from observability_agent.agent import send_query

await send_query("What's the current CI status for facebook/react?")
followup = await send_query(
    "Are there any flaky tests in the recent failures? You can only make one tool call.",
    continue_conversation=True,
)
```